**Q: On our Team plan I get "Project coordinator is off for your organization" in Claude Code. Who fixes that?**

An Owner does. On Team and Enterprise plans, ask an Owner to turn Projects on. Claude Code Projects, the public beta feature in which Claude coordinates related tasks as threads, can look unavailable in three ways, and all three call for that same request:

- The **Projects** item doesn't appear at all.
- You see "Project coordinator is off for your organization".
- You see "Projects aren't available to you right now".

If you're on a custom role, there is one more thing to ask for: have the Owner check the permissions that your role needs.